A customer-support bot might draw on a fixed policy text, the profile of the customer in this session, content that shifts with each turn, and a random request ID. For Claude API prompt caching, these should be rendered from least to most changeable, with the ID dropped or placed last, since any change invalidates what follows it. The four inputs illustrate the four stability classes: never changes, changes per session, changes per turn, changes per request.